Ten tools make up the set that one Claude marketplace connector offers for working with sales conversations. Grouped by what their names mention, two refer to calls (`search_calls`, `get_call_details`), three to teams (`list_teams`, `get_team`, `get_team_members`), and one each to reps (`list_reps`), scorecards (`get_scorecards`), snippets (`create_snippet`) and an org overview (`get_org_overview`). The tenth, `ask_attention`, carries the name of the connector itself, which is Attention.